Claude Code required no implementation at Mintlify: the documentation platform's engineers installed it and started using it the same day, according to Anthropic's case study. The team applied it to implementing features, refactoring legacy code, debugging complex issues and writing tests. It proved particularly valuable for framework migrations and for helping engineers understand unfamiliar parts of the codebase. One authentication system refactor, estimated at 3-4 days of work, was completed in 6 hours.